A mobile game studio has finished a prototype, and Tomás, its build engineer, wants the build bot's account taken out of that project's area. His script passes two IDs in a row, the bot's first, and Python rejects the call.

In the Anthropic Python SDK, the method that removes a workspace from a service account is `client.organization.service_accounts.workspaces.remove(workspace_id, *, service_account_id)`. The order differs from what Tomás assumed. `workspace_id` is the positional argument. `service_account_id` comes after the bare `*`, which makes it keyword-only, meaning it has to be passed by name. The call sends DELETE /v1/organizations/service_accounts/{service_account_id}/workspaces/{workspace_id} and returns a `WorkspaceRemoveResponse`.

```python
# client is the SDK client
result = client.organization.service_accounts.workspaces.remove(
    workspace_id,
    service_account_id=service_account_id,
)
```

The URL names the service account first, while the Python call puts the workspace first.